Lucas is writing an internal FAQ for a retail chain's operations staff about which requests include details like folder paths and user names. His draft says only two kinds ever will. He wants to know whether that stays true for people who have Claude act in a browser.

It won't stay true. In Claude Desktop on third-party (3P) with an LLM gateway, turning on `inferenceGatewayAutoModeServerChecks` (since version 4.16336.0) makes Auto and Claude tab Manual requests carry an `anthropic-beta` value and `safeguards`, session details such as rules, folder paths and a user name. A built-in check of risky actions runs until Anthropic ends it. Once it ends, other modes can send both as well, for browser actions, wherever Auto mode is allowed. Lucas adds that case to the FAQ, and notes that turning off **Allow Auto mode** keeps session details from the provider in Code.